A finance director at a furniture maker is reviewing a request from the marketing team. The team wants software to help the brand get found when shoppers ask AI tools for advice. Before approving anything, he asks what the product says it is for and whether its goal connects to sales.

The product in question is the AirOps AI Marketing Platform, and its Claude Marketplace listing states the aim in one sentence: "Turn AI discovery into revenue with AEO strategy, multichannel execution, and agents for marketers." The stated goal is revenue from AI discovery. The listing names three means of getting there: AEO strategy, execution across multiple channels, and agents made for marketers. The director can note this as the listing's own description of what the platform, which is powered by Claude, sets out to do.